**Q: When I wire a new flow into my commerce-agents project, can I register its tools only on requests that need them? And do I have to build the write checks myself?**

The `/add-commerce-flow` command in the commerce-builder plugin rules out the first idea: a tool keeps a permanent slot in the registry, whatever the request, as the commerce-prompt-caching skill explains. Two more wiring rules apply. A write tool goes through the role's gates, and a presentation tool goes through enrichment; the commerce-trust-safety and commerce-ui-tools skills cover these.

On the Python path you don't build either, because the gates and the enrichment both come with the executor that the project imports from the anthropics/commerce-agents reference packages.